Guests text a hotel's concierge bot, and each Claude API request behind it is enormous. It carries definitions for dozens of tools, the full local dining guide, and sometimes a huge photo of a broken lamp, even when the guest only asks for towels. The developer wants to know how much trimming could be worth before rewriting anything.

This is the input-hygiene ceiling. Input-hygiene levers target three kinds of input spend: reference material (the dining guide), tool schemas (the definitions), and oversized media (the photos). They work by removing that input or deferring it. The ceiling is the share of input spend going to whatever would be removed or deferred. Input hygiene counts as a free win, lowering cost without lowering output quality. If the dining guide is also counted in a prompt-caching estimate, the two savings overlap and cannot both be claimed.